**Q: Our Claude Console dashboard says "No team members found" even though everyone uses Claude Code daily. What's going on?**

The **Allow Claude Code metrics logging** setting may be off. The same cause can make the Claude Code Analytics API return no records. An Admin or Owner needs to look for the setting on the Console page titled **Data privacy** or **Data controls** and turn it on if it's off.

One warning first: if your organization uses Zero Data Retention, check how metrics logging affects it before enabling the setting.

After switching it on, allow two days for Claude Code to start reporting usage, so an empty team insights table the next morning doesn't mean the fix failed.